`managed-settings.json` is the file that IT pushes to devices to deliver endpoint-managed Claude Code settings, and its system path depends on the operating system:

- macOS: `/Library/Application Support/ClaudeCode/managed-settings.json`
- Linux: `/etc/claude-code/managed-settings.json`
- Windows: `C:\Program Files\ClaudeCode\managed-settings.json`

OS-level permissions should keep end users from modifying it. Claude Code ignores the file if server-managed settings from the Claude Enterprise admin console deliver any keys.